**Authentication through AWS and the missing sign-out command**

On Amazon Bedrock, AWS credentials take care of authentication for Claude Code. To change those credentials, the region, or model pins, you can reopen the setup wizard at any time with `/setup-bedrock`. Because AWS credentials handle authentication, one Claude Code command is not available while Amazon Bedrock is in use, and that command is `/logout`.